**Q: All the heavy lifting for an MCP Task happens on my own MCP server. Why is runtime still piling up on the Claude Managed Agents side?**

Because the thread doesn't go idle. An MCP Task is a call that the MCP server runs as a long-lived job in a session with async tools (part of the Managed Agents beta). While that task runs, the thread's status stays `running`, and runtime accrues for that whole period, no matter where the computation takes place. A call that becomes an MCP Task can stay open for up to 24 hours, so an eight-hour task means eight hours of the thread in `running`. Account for that when you plan long tasks.